Emailing an invitation to a Claude artifact to someone outside the organization is covered by the flag `artifact_outside_organization_invites_enabled`, which does not govern invitations inside the parent organization, as another setting handles those. Seeing who is viewing an artifact corresponds to `artifact_presence_enabled` ("Viewer activity" for admins). Sharing an artifact with the entire organization corresponds to `artifact_organization_wide_sharing_enabled`. The enforced true/false state of each comes from the Compliance API's effective organization settings endpoint, `GET /v1/compliance/organizations/{organization_id}/settings`.